**How do I get a list of every plugin in our org through the API? Will it include the ones people made for themselves?**

Call List Plugins in the Claude API: `GET /v1/organizations/plugins`. It returns the Plugins created under your organization, with the most recently created first. Personal ones are included. The result covers two groups: Plugins in the organization's own plugin marketplaces, and Plugins in members' personal plugin marketplaces. If you want only one group, set `owner_type` to `organization` or `user`. The endpoint belongs to the Plugins API, which is open only to Claude Enterprise organizations, so Claude Platform (Claude Console) organizations and organizations with HIPAA readiness enabled can't use it.